After an async call ends in a Claude Messages API conversation, its custom tool's definition still has to be sent. The requirement lasts while the call's running result (the `tool_result` with `status: "running"`) remains in `messages`. Dropping only the late result leaves that running result behind, so the remedy is to restore the definition. A request without it gets a 400 error containing `only when the call's tool is a custom tool that the request defines`.